Can a call to the Claude API from Go last more than 10 minutes in total with default settings? It can when retries are involved, because the Anthropic Go SDK applies its 10-minute defaults to each attempt separately. One of those defaults times out an attempt at a non-streaming Messages request. The other belongs to the default HTTP client, which gives up on any Claude API request after waiting 10 minutes for the response headers. Limiting the whole call requires a context that has a timeout.